Pulled from the team vault, a year-old credential is rejected when a textile group's innovation unit wires up its first activity report. The unit's Claude Console organization is linked under the group's parent organization and has Enterprise Frontier Safeguards, and the Compliance API was recently turned on for the unit alone.

Timing explains the refusal. A key created in such an organization before the Compliance API turned on for it alone can cover every organization under the parent. Claude Platform's Compliance API rejects that key with a 400 `invalid_request_error`, and `error.details.error_code` reads `api_key_not_restricted_to_organization`.

Editing parameters or retrying will not clear it. The steps are:

1. Create a new Console Admin API key in the unit's own organization. The new key is restricted to that organization.
2. Replace the stored credential with it.
3. Resend the request.